File checks reuse three pieces of configuration from prompt checks in Inference hooks: the endpoint, the signing secret and the **Failure handling** setting. A file check, in beta for Claude Enterprise organizations, sends details of a claude.ai upload to the organization's AI security server so that it can allow or deny the file. **Failure handling** is the setting that determines the outcome when that server doesn't answer.